The `user-profiles-` prefix marks a group of Claude API betas that can interfere with zero data retention (ZDR) approval checks. Some of those betas drop the approval status from a retrieved user profile. A platform that retrieves the profile of an end customer (one of its own customers who applied to Anthropic for ZDR) therefore sends no beta with that prefix. This Python call sends none:

```python
client = anthropic.Anthropic()
profile = client.user_profiles.retrieve(profile_id)
print(profile.programs)
```